An open-source maintainer invited his bot to the project's Discord server. It answers his DMs, yet it stays silent in the help channel, and he wonders whether each discussion thread will also need setting up.

In the Claude Code Discord plugin from Anthropic's claude-plugins-official repository, guild channels, meaning the channels inside a server, are off by default. Each one has to be opted in individually. The key is the channel's snowflake, its numeric Discord ID, and not the ID of the guild:

```
/discord:access group add 846209781206941736
```

To disable the channel again, he runs:

```
/discord:access group rm 846209781206941736
```

Threads need no entry of their own, because a thread inherits the opt-in of its parent channel. Enabling the help channel once covers the threads under it.